Leaving off the end date worked fine in the month-to-date script that a veterinary-clinic software team uses to total Claude tokens. Now they want the same figure drawn as one bar per day.

In the Usage and Cost Analytics API, which is in beta, `ending_at` is optional only for unbucketed requests. When omitted, it falls back to the current time or to 31 days after `starting_at`, whichever comes first. Once `time_bucket_width` is set (`1m`, `1h`, or `1d`, which splits rows by UTC bucket), `ending_at` is required. It is also exclusive: the instant it names lies outside the range. To chart September 1 through 14 with the Python SDK, name the start of the 15th:

```python
import anthropic

client = anthropic.Anthropic()

rows = client.beta.organization.analytics.usage.list(
    starting_at="2026-09-01T00:00:00Z",
    ending_at="2026-09-15T00:00:00Z",
    time_bucket_width="1d",
    order_by="time",
    order="asc",
)

for row in rows:
    print(row.starting_at, row.usage.total_tokens)
```